With the Fireflies connector, Claude has four ways to search a user's Fireflies meetings: by keyword, by person, by date or by channel. Claude can also pull exact quotes out of those meetings, and each quote comes with the moment at which it was said, so the wording can be tied to its place in the call.